Knowing that a project runs Claude Haiku 4.5 "on Bedrock" does not settle which model ID it needs, since the model has two there. The deciding question is whether calls go through InvokeModel or Converse, the APIs of the `bedrock-runtime` endpoint. If they do, the ID is `global.anthropic.claude-haiku-4-5-20251001-v1:0`. For the Amazon Bedrock platform entry that Anthropic lists separately from `bedrock-runtime`, the ID is `anthropic.claude-haiku-4-5`.